A PHP application schedules rehearsals for community choirs, and its agent should remember each singer's vocal range from one session to the next while running tools on the company's own server.

Memory stores in Claude Managed Agents hold such notes, but in a self-hosted environment the worker has to download and sync them, and only some workers do. The PHP SDK does not mount stores. Neither do the C#, Java, Ruby and Rust SDKs, nor the `ant` CLI worker.

The team therefore needs a worker built on the Python, TypeScript or Go SDK. It can be an always-on `EnvironmentWorker`, or a per-session container that calls `handle_item()` (Python), `handleItem()` (TypeScript) or `HandleItem()` (Go) with the session's `ANTHROPIC_WORK_SECRET`.

The platform matters too: this feature is not offered on Claude Platform on AWS or on Claude Models on Google Cloud (Anthropic managed).